**Q: Opus 5.6 specs, quickly: how much goes in, how much comes out, does it handle images, and how recent is its knowledge?**

Claude Opus 5.6 has a context window of 1M tokens. Its maximum output is 128K tokens, which is the limit on the synchronous Messages API. Input can be text and images, and output is text. Relative to the current Claude lineup, its latency is rated Moderate. Two cutoffs are published, and both are October 2026: the training data cutoff, and the reliable knowledge cutoff, meaning the date through which the model's knowledge is most extensive and reliable.